Carmen is adding a "set by" label beside each Claude Tag setting in her company's admin tool and needs to turn raw values into readable text.

The Claude API's beta List Slack Workspaces endpoint reports each origin as a `BetaClaudeTagSettingSource`, an object in `sources` whose `type` names the level. Four of its types map as follows:

- `slack_channel`: the addressed channel itself, with a `slack_channel_id` starting with `slch_`.
- `slack_workspace`: one of the organization's workspaces, with a `slack_workspace_id` starting with `slws_`.
- `slack_default`: the organization's Slack defaults, which have no identifier.
- `default`: no level sets a value, so the built-in default applies.

Carmen should label the last two differently, since only `slack_default` refers to the organization's own defaults. The types `slack_parent_channel` and `slack_grid_channel` also exist.